# Unfinished server calls beside async tools

Async tools in the Claude Messages API let a tool call receive a running result while work continues and a late result afterward. Claude can use the wait tool to wait for them. Server tools and the MCP connector can share the request, though their own calls can't be async. Combining them introduces a state that the application must recognize: the unfinished server call.

A `server_tool_use` or `mcp_tool_use` block is unfinished when no later block in the same response carries its `id` as `tool_use_id`. The API runs the call when the next request arrives, and the response's `stop_reason` decides what that request holds.

With `pause_turn`, the application returns the response with no `user` message following it. A late result that is ready should stay queued until after the next response that isn't paused. The API does accept a late result alongside the paused response, but Claude might read it as text in the other tool's output, tell the user, and wait.

With `tool_use`, the ordinary pattern applies: one `user` message answers the response's `tool_use` blocks. A call's first result may be a running result, and late results from earlier calls may join the message. The application must not hold a wait call in this state.

Any other value, `max_tokens` for instance, means the response is left out of `messages`.

One restriction concerns the user's own words. As long as a server tool call, an MCP connector call, or a run of Claude's code remains unfinished, the `user` message is limited to `tool_result` blocks. Text that the user typed in the meantime is kept back until a response leaves none of those unfinished.